**We have slow tools, so I'm raising `limits.mcp_call_timeout` to `10m` on self-hosted Claude Managed Agents. Does that affect anything in agent identity?**

Yes, it moves the floor for `agent_identity.token_lifetime`. The minimum lifetime is `limits.mcp_call_timeout` plus `1m`, and the maximum is `15m`. With a `10m` timeout the allowed range becomes `11m` to `15m`, and the default of `5m` falls below it, so set the lifetime explicitly in the settings file or with `CMA_AGENT_IDENTITY__TOKEN_LIFETIME`.

The value is the time from an agent token's `iat` claim to its `exp` claim. A token that the server has already sent stays valid until its `exp`, so a longer lifetime means each sent token remains usable for longer.